**Attaching files to a web page with the Claude browser toolset**

Putting one or more files into a page's file-input element through the Claude Messages API browser toolset requires an element reference for that input; a viewport coordinate is not accepted as the `target`. The files are named through `paths`, `document_ids` or both, and leaving out both fields is not allowed. The reference has type `BrowserRefTarget`, and the action that does the work is `file_upload`, with this input:

```
BrowserFileUploadInput
  target: BrowserRefTarget
  document_ids: optional array of string or null
  paths: optional array of string or null
  tab_id: optional string or null
```